Keeping the VS Code file explorer on the left with Claude Code shown on the right became an option on December 2, 2025. To use that layout, a person needed VS Code version 1.97 or newer and had to choose the sidebar as Preferred Location in the config. Claude Code 2.0.56 delivered it through the VS Code extension's support for VS Code's secondary sidebar.